Three small bakeries use a recipe-costing assistant, and a developer suggests pointing all of them at one shared Anthropic-side record to keep things tidy. A fourth client, a franchise software firm, offers Claude onward to its own franchisees.

Enterprise Frontier Safeguards (EFS) needs a single user profile per customer, so the bakeries get three. The eligibility mark on a profile covers only the customer it was made for, which rules out sharing it or passing it to another customer. The franchise software firm is the exception in number: a customer who serves Claude to their own customers takes two user profiles.

Each user profile ID is stored with the matching customer record. A customer's profile shouldn't change. If a change can't be avoided, it happens no more than once in any 30-day period.